Sign-up for Claude Platform on AWS creates a new Anthropic organization, and an organization you already have with Anthropic can't be converted into one for this platform. Amazon Bedrock differs here, since neither `bedrock-mantle` nor `bedrock-runtime` requires an Anthropic organization. The offerings also differ in where they are available. Claude Platform on AWS covers all AWS commercial regions, while Bedrock availability follows the Amazon Bedrock regions list.